A plugin with a hook and a background monitor passed straight through the nightly filter at an online brokerage's engineering team. The filter catches plugins whose `reach` is `remote` and scans that ended badly, and this plugin had neither.

The Plugins API for Claude Enterprise organizations supports a stricter job with one or both of two extra tests. The first flags any plugin whose `reach` (how far a version reaches on members' machines and beyond) is anything other than `contained`. That adds `privileged`, which covers hooks and monitors, along with `null`, meaning unclassified, and any value added later.

The second flags a plugin whose `content_scan` or `content_scan.assessment` is `null`, which means no completed scan is reported. Use this one with care: where content scanning is off, it can flag every plugin. Both fields come back from `GET /v1/organizations/plugins`. `reach` is a stored value and can understate an older version's reach.